**`tool_result`-only delivery and what it does not guarantee**

Delivering async results exclusively in `tool_result` blocks does not ensure that Claude looks for results only there. While an async call on the Claude API is running, Claude sometimes takes outside text in a `user` message, such as a message your application relays or a log that a user pastes, for that call's result. Do not depend on Claude's reading of such text to hold back a risky step; enforce the approval or check in code.